**Why an image takes more buffer space than its file size (Claude Agent SDK, Python)**

The size of an image on disk understates the room it needs in an agent's messages. A chart of roughly 200KB arrives as roughly 270KB or more, and the surrounding message adds overhead beyond that. The extra volume counts against the message buffer, which `max_buffer_size` in `ClaudeAgentOptions` limits to 1MB by default, so image work can trigger buffer overflow errors. The reason for the increase is that the Claude Agent SDK for Python carries images in messages in base64-encoded form.